**Briefing: The Operating Rules Behind `/start` in the Zoom Plugin**

**What it is.** `/start` invokes the `start` skill, the default entry point of the Zoom plugin for any Zoom integration or app idea. The plugin is a partner-built Claude plugin kept at `partner-built/zoom-plugin` in the GitHub repository anthropics/knowledge-work-plugins. A skill here is a file of instructions for Claude, and this one decides a request's route, meaning which of the plugin's other skills should take it.

**What it guards against.** The skill aims to head off common early mistakes in Zoom integrations, above all mixing up the Meeting SDK with the Video SDK and mixing up the REST API with MCP.

**Its four rules.** The skill closes with a numbered list that Claude is told to follow:

1. "Prefer one clear recommendation over a product catalog dump."
2. "Ask a short clarifier only when the route is genuinely ambiguous."
3. "Keep the first response architectural and actionable, then go deep."
4. "Pull in deeper references only when they directly help the current decision or implementation."

**How the rules divide.** Rules 1 and 2 concern the choice itself. Claude should favor a single recommendation over a survey of Zoom products, and it should put a clarifying question to the user only where the route is truly unclear, keeping that question brief. Rules 3 and 4 concern depth. The first reply stays at the level of architecture and gives the user something to act on, and detail follows later. Deeper reference material has a condition attached: it must directly help with the decision or implementation at hand.